To let sessions that use a Claude Tag Bundle reach a service that expects a bearer token, store the token in the Bundle and name the host it goes to. The header's `value` is its whole value, scheme included, and it is never returned or tried against the service. In an Anthropic-hosted environment, the credential does not apply to Claude's fetch tool or to API requests and Git operations on GitHub.

```bash
curl https://api.anthropic.com/v1/organizations/claude_tag/bundles/$BUNDLE_ID/credentials \
  -H 'Content-Type: application/json' \
  -H 'anthropic-version: 2026-10-21' \
  -H 'anthropic-beta: experimental-claude-tag-2026-10-21' \
  -H "Authorization: Bearer $ANTHROPIC_API_KEY" \
  -d '{"allowed_hosts": ["api.example.com"], "auth": {"headers": [{"name": "Authorization", "value": "Bearer YOUR_TOKEN"}], "type": "bearer"}, "display_name": "Internal billing API"}'
```

That request is the beta Create Bundle Credential endpoint with a `bearer` credential.